The classic Zoom OAuth scope `phone:read:admin` covers reading outbound calling countries and regions, and outbound calling exception rules, at four levels: account, site, common area and user. It also covers policy details through Get account policy details, Get group policy details and Get user policy details. This listing for the Zoom Phone permission comes from the Classic OAuth Scopes reference in the partner-built Zoom plugin, part of Anthropic's knowledge-work-plugins GitHub repository.